**Exercise: in scope or out, eval or not?**

Preserved thinking, found on models such as Claude Fable 5.2 and Claude Opus 5.5, requires a replayed `thinking` block to match the `system` prompt, `tools` and earlier `messages` it was produced with. Work through a fictional company's codebase.

**Part A. Which of these belong in the migration?**

1. A research agent hosted on Claude Managed Agents.
2. A Claude Agent SDK app that receives one fixed system prompt.
3. A Claude Agent SDK app whose system prompt changes during a conversation.
4. A module that adds tools when an MCP server connects.
5. A loader that rebuilds conversations from a database after a process restart.
6. A size cap that removes old images.

*Answers.* Item 1 is out, as anything whose history Claude Code or claude.ai manages would be. Item 2 is out, but item 3 loses that exemption because it depends on an unchanged system prompt. Items 4 to 6 are in: scope covers all code that builds or touches the three compared parts between two requests of a conversation. That reaches from the request builder to compaction or truncation, reminder or context injection, media handling, plugin connections, sub-agent transcripts, model switching, persistence and resume, restarts and deploys.

**Part B. Which fixes need an eval?**

1. Making the loader return messages exactly as they were sent.
2. Swapping in a different compaction scheme.
3. Sending reminders less often.
4. Dropping thinking deliberately at a boundary.

*Answers.* Fix 1 preserves behavior by construction, since only the handling of history changes. Fixes 2, 3 and 4 can alter behavior and call for the eval; fix 3 changes what Claude is told or trusts, as moving a file out of `system` would. A safety fix never waits for the eval.